**Hiding the "What's new" nudge in Claude Desktop on 3P**

After an update, Claude Desktop on 3P (third-party deployments) can show a "What's new" nudge, and it also offers new-feature tips without being prompted. An organization that wants both hidden has one switch, from version 1.21459.0 onward. The switch doesn't block access to release notes, which users can still open on their own. It appears in the app as "Hide feature announcements", is false unless changed, and is the boolean managed-configuration key `disableFeatureDiscovery`.